**Background compaction as a two-state machine (Claude API, Python SDK)**

Background compaction (beta header `compact-2026-09-04`) has Claude summarize older messages into a compaction block while the chat carries on. Anthropic's Python example can be read as a machine with two states, held in a variable called `pending`.

**Idle (`pending is None`).** After each reply, the program adds `response.usage.input_tokens` and `response.usage.output_tokens`. Output counts because the reply is sent again in the next request. The program leaves this state only if the sum exceeds `COMPACT_AT_TOKENS`, the turn is not the last one, and nothing is pending. The example's value of 2000 is low on purpose so that a short chat compacts; a real application sets it near its input budget. On leaving, the program sends the compaction request and notes how many messages it held as `sent`.

**Pending.** Turns keep being appended to the full history, and no second compaction request may start. Each turn opens with this test, where `swap_in` performs the replacement:

```python
if pending is not None and pending.done():
    swap_in(history, pending.result(), sent)
    pending = None
```

**Back to idle on success.** With `stop_reason` `"compaction"`, exactly the messages that were sent leave the front of the history, and the returned message takes their place. The test runs before the user message is appended, so the first request after the block's arrival carries the swapped history. That timing keeps valid the thinking produced while the summary was being written.

**Back to idle on failure.** Any other `stop_reason` means there is no summary, so the full history stays.

**Exit.** If the loop finishes in the pending state, the program blocks on `pending.result()` and swaps before saving or continuing, which preserves a late summary. It then calls `executor.shutdown()`.